Chrome DevTools opens inside Claude Desktop with a keyboard shortcut: `Command-Option-I` on macOS or `Ctrl+Alt+I` on Windows. Before using it, create a `developer_settings.json` file that sets `allowDevTools` to true. Two DevTools windows then appear, one for the main content window and one for the app title bar window. The tools help investigate client-side errors when debugging Model Context Protocol (MCP) integrations.